An engineer at a telecom vendor faces a codebase too large to scan in full, and the findings he does get arrive with severity ratings that ignore how the system is deployed.

In Anthropic's find-and-fix loop, described in the May 27, 2026 guide "Using LLMs to secure source code", one document addresses both problems. The threat model, which defines what counts as a vulnerability, is used in two places.

During discovery, when models look for vulnerabilities, it acts as scope. It is used to partition the code, prioritize targets and skip what is out of scope, which helps with large codebases that cannot be scanned entirely.

During triage, when findings are deduplicated and prioritized, it acts as a filter. After a broad scan, the threat model is used to better calibrate severity to the particular system and environment.